Imagine shared code that attaches a workspace ID to every Claude API call it makes. If that code runs with a Developer API key scoped to one workspace, the ID it sends must match the workspace that the key belongs to. Dropping the ID altogether is equally valid for this kind of key. The header in question is `anthropic-workspace-id`, which is optional for single-workspace keys but restricted to the key's own workspace whenever it is present.